`store_mandate_receipt` saves an AP2 receipt in the Claude Cookbook fraud-review agent (Claude Managed Agents with MongoDB Atlas). The host-side Python handler for the `record_decision` tool calls it only when the decision is approve and the transaction has a `mandate_id`. It receives the database handle, the `mandate_id`, the `agent_pk`, the SHA-256 hash of `checkout_mandate_jwt` and the string "approve". The stored receipt later powers double-spend detection.

```python
if txn_doc and txn_doc.get("mandate_id"):
    checkout_hash = hashlib.sha256(txn_doc["checkout_mandate_jwt"].encode()).hexdigest()
    store_mandate_receipt(
        db, txn_doc["mandate_id"], txn_doc["agent_pk"], checkout_hash, "approve"
    )
```